A Claude Code user who wants xhigh effort for a single turn, while keeping the session's own effort setting untouched, can get it from the CLI. Including one word in the terminal prompt lifts that turn alone, provided the model in use supports it, and nothing about the session's configured effort level changes. The word to type is `ultrathink`.